**Q: Sales-assisted Claude Enterprise customer here. Who do I talk to about cutting our seat count?**

Your account manager. On sales-assisted Claude Enterprise plans, changes to the seat allocation, including removing seats, are something you discuss with the account manager for your organization.

This differs from self-serve Enterprise plans, where seats can't be removed during the annual term and reductions apply only at renewal. Whichever type you have, removing members from the organization doesn't shrink the allocation. Their seats simply become available for someone else, and the bill is unchanged until the total seat allocation itself goes down.